**Which parts of a Claude Enterprise report loader survive migration**

Column mappings mostly survive: metric and amount fields, user `actor` fields and `data_refreshed_at` carry over. The traversal does not. A loader written for the legacy `usage_report` or `cost_report` walks oldest-first time buckets and sees empty ones as well. The beta Usage and Cost Analytics API sends ranked rows instead, sorted by `order_by`. The loader has to take the period from each row's `starting_at` and `ending_at`, the metrics from `usage` or `cost`, and the dimensions from `group`.